`client.beta.sessions.events.send` in the Anthropic Python SDK sends events, such as a user message, to a Claude Managed Agents session. Called inside an active OpenTelemetry span, and with SDK tracing set up in the application, it yields an SDK span and a Claude API span nested under yours. Here `client` is an SDK client and `session` is an existing session:

```python
from opentelemetry import trace

tracer = trace.get_tracer("my-service")

with tracer.start_as_current_span("summarize_issues"):
    client.beta.sessions.events.send(
        session.id,
        events=[
            {
                "type": "user.message",
                "content": [{"type": "text", "text": "Summarize the open issues"}],
            },
        ],
    )
```